**Why the dollar amount leads an approval request**

When an owner approves a batch of vendor bills, the real decision is about how much money is involved. For that reason Claude is instructed to name the total dollar amount ahead of the approval question and not to add it afterward. One illustrative wording opens with "That's USD 22,140 out on Thursday" and only ends with "Send it?" This ordering is a rule of the ap-processor skill, which ships in Anthropic's Small Business plugin.